The time configuration report is an output of the `onboarding` skill in Anthropic's Claude for Manufacturing plugin. It lists the time zone declared for each data source, sets out the plant's shift and day boundary rules, and gives the result of the offset self-check, a test that cross-checks a shared event for clock skew. The result is reported even when it is zero.